**`adapt-prior-model.md` and the start of Path B**

`design-space-explore/reference/adapt-prior-model.md` is the procedure that Path B runs in the `rfq-to-quote` skill of Anthropic's Claude for Manufacturing plugin. Path B adapts a different part's existing model to a customer's drawing, and the `design-space-explore` skill uses this same mechanism for its variants. The user opens the prior model in Fusion, the CAD tool. The skill has Claude inspect it read-only for name, reference, version, parameters, bodies, sketches and unsaved changes, then compare it with the drawing and list each difference in this form:

```
parameter: prior value → drawing value, view and zone
```